**Q: Why would CloudWatch container logs stay empty in riv2025-long-horizon-coding-agent-demo when OTEL is configured?**

No confirmed cause is given. LEARNINGS.md in Anthropic's archived repository anthropics/riv2025-long-horizon-coding-agent-demo lists three possibilities for the empty logs, where OTEL means OpenTelemetry:

1. The container entrypoint does not wrap Python with `opentelemetry-instrument`, so auto-instrumentation of Python logging is never activated.
2. Exporting logs may require the environment variable `OTEL_LOGS_EXPORTER=otlp`, which is not set by default.
3. The ADOT sidecar, the OpenTelemetry process that runs alongside the agent container, may forward only traces and metrics and not Python logs.

All three are offered as candidates to test, and LEARNINGS.md does not say which one is responsible.